The Plaid switch under "Connectors" turns Plaid off or on for chats in Claude on the web and Claude Desktop. Click "+" in the message box, click "Connectors," then switch Plaid off or on. Plaid is the network through which Claude reads accounts linked in Personal Finance, a feature in beta on Pro, Max, and Ultra plans in the US only. Claude for iOS and Android uses different steps.